A colleague sends Farah a `server.json` file for an MCP server package and tells her to import it. Before running anything from a file like that, she normally opens it in an editor and works out by hand which command it would launch and with which settings.

The web client of MCP Inspector v2 puts that review in front of her. Before it saves an imported `server.json` launch, it shows the exact command and every environment-variable value. It flags runtime-control variables such as `NODE_OPTIONS` and `npm_config_registry`, and it requires her confirmation. A package that has an invalid environment-variable name or unsafe tokens is rejected.

Farah should read the command and any flagged variables before confirming. A stdio server that the Inspector starts runs as a process with her own user privileges, so the review informs her decision but does not isolate the server.